The **OTLP endpoint** is the URL of an organization's OpenTelemetry collector, such as `https://collector.example.com`, and it controls whether Cowork exports telemetry at all. Events are exported only when an admin configures it. The field is in **Organization settings > Data and privacy**, under **Monitoring**, for Team and Enterprise plans. Cowork loads settings when a session starts, so sessions already running can keep the old configuration until a new one is started.